**`"fallbacks": [{"model": "claude-opus-4-8"}]`**

This body field names Claude Opus 4.8 as the model that re-runs a request after a policy decline by Claude Fable 5.2. It is a beta feature, so it travels with a header, and including both by default is recommended for Fable 5.2 calls to the Messages API:

```bash
-H "anthropic-beta: server-side-fallback-2026-07-01"
```

The Batches API rejects `fallbacks`. Amazon Bedrock, Vertex AI and Microsoft Foundry do not offer it, and it is not listed for Claude Platform on AWS.